**Is there one standard way Anthropic recommends for running Claude on AWS? I'd rather just pick the default and move on.**

No. Anthropic's on-demand webinar "Enterprise Transformation with Claude on AWS: Paths to Production" says plainly that "There's no single path to running Claude on AWS." It ties the choice to three things about your company. The first is what your compliance team needs. The second is what your engineers are already using. The third is how many people across the company need access to Claude. Because those answers differ from one organization to the next, the webinar walks through multiple ways to reach production and does not name a default.